Before approving a new integration for his growth team, an analytics lead named Henrik wants to know exactly which tools deal with asking questions of the data. Some of his colleagues write queries, and others would start from a question in everyday words.

The PostHog connector for Claude lists two query tools on its Claude marketplace page:

```
query-run
query-generate-hogql-from-question
```

The first is `query-run`, named for running a query. The second is `query-generate-hogql-from-question`, named for generating HogQL from a question. HogQL is one of the two ways of querying analytics that the listing describes, and natural language is the other.

Henrik can note that both names start with `query-`. A similarly named tool, `insight-query`, also appears in the listing, but it belongs with the insight tools.